**Q: A colleague told me Claude for Manufacturing is built on a folder of exports rather than a live link to our MES. Is that true?**

Your colleague is right. The plugin's data foundation is not a connection to the MES (manufacturing execution system). It is a folder where the plant's existing scheduled exports land, on a predictable path and cadence. Group 3 of the `onboarding` interview sets this up in four moves. Claude is to ask where the exports land, list what is actually there, infer what each file is from its headers and have you confirm it, and record the refresh cadence and coverage window for each file.